Two questions about desktop extensions in Claude Desktop have managed answers: whether extensions are allowed, and whether they must be signed. Each is a boolean that was part of the baseline set of MDM keys listed under v1.3036.0, dated 2026-04-16. The keys were once called `isDxtEnabled` and `isDxtSignatureRequired`. After the rename, allowing extensions is `isDesktopExtensionEnabled` and requiring signed extensions is `isDesktopExtensionSignatureRequired`.